`max_list_cost`, inside a `budget` of type `limit`, sets the per-run cap of a Claude Managed Agents (beta) scheduled deployment. The object matches the shape of a session budget and is accepted on create or update. In Python, with `"2000"` in cents ($20):

```python
client.beta.deployments.update(
    deployment.id,
    budget={
        "type": "limit",
        "max_list_cost": {"amount": "2000", "currency": "USD"},
    },
)
```

Only runs started after the update use the new cap. A session that is already running retains its original cap, changeable through the session itself.